# Questions and answers: getting project status from Claude Tag

**What does Claude Tag do for someone running a project in Slack?**

Claude Tag puts Claude in a Slack channel, where people reach it by writing `@Claude`. For a project lead, it gathers status, publishes digests that would otherwise be compiled by a person, and stays on contracts, design reviews and pull requests until they close. The aim is that the team doesn't have to ask for updates.

**Where does the request go?**

It goes in the project channel. The prompt is simply a Slack message pasted there.

**What does Claude read in order to answer?**

Claude reads the history of the channel, together with any trackers that have been connected to it.

**Where does the answer appear?**

Claude posts its progress and the result in the thread under the message that made the request.

**I was away for several days. How do I catch up without scrolling?**

Ask for a one-time status update, which collects status spread across days of channel messages into a single digest. For a team in the middle of a migration, the message could be:

```text
@Claude where are we on the migration? What's blocked and on whom?
```

**What will that digest contain?**

It covers what moved, what is blocked, and on whom each item is blocked. The content comes from channel history plus whatever trackers are connected, and it arrives in the thread of the question.